An operations engineer wants one database row per agent run, whether the run worked or failed. Her draft has two separate insert functions, because she assumed that failed runs in the TypeScript Agent SDK report a different set of numbers.

One function is enough. `SDKResultMessage`, the final result message, has a success arm and an error arm, and both always carry `uuid`, `session_id`, `duration_ms`, `duration_api_ms`, `is_error`, `num_turns`, `stop_reason`, `total_cost_usd`, `usage`, `modelUsage` and `permission_denials`.

```typescript
function toRow(result: SDKResultMessage) {
  return {
    id: result.uuid,
    session: result.session_id,
    ms: result.duration_ms,
    apiMs: result.duration_api_ms,
    turns: result.num_turns,
    stopReason: result.stop_reason,
    cost: result.total_cost_usd,
    denials: result.permission_denials.length,
  };
}
```

Her stop reason column must accept nulls, as `stop_reason` is a string or null. `modelUsage` is an object keyed by model name, and `total_cost_usd` is an estimate, not a billing statement.